After a refused Claude request has been retried on another model, a following turn on that model can read the conversation from cache, even if the retry billed those tokens as cache reads instead of writes. The write really took place; only its pricing was different. This is how fallback credit behaves, the Claude Platform beta enabled by `fallback-credit-2026-07-01`: it is a billing adjustment that leaves the cache write in place.